**Q: How does claude-for-legal's stakeholder-summary skill know which escalations actually went out?**

A: It counts draft files. In the commercial-legal plugin, `escalation-flagger` is the skill that routes a review finding to an approver, and it produces drafts named in the pattern `escalation-*.md`. The stakeholder-summary skill directs Claude to read the review folder, or the matter folder, for those drafts, and to count the ones produced since the review was written. Each draft names one approver, so the number of qualifying drafts serves as the number of escalations routed. That figure is then compared with the number of approvers that the upstream review memo named.